Two environments, one goal: a dental-lab software company wants Claude to reach its private order-tracking server from a test machine now and from its Kubernetes cluster later.

An MCP tunnel on Claude Platform (research preview) connects a workspace to private Model Context Protocol (MCP) servers, and each deployment involves two decisions. The first is the target: the Anthropic Helm chart for Kubernetes, or Docker Compose for a single host or local testing. The second is how setup authenticates. Programmatic access through Workload Identity Federation suits teams with an OIDC identity provider such as a Kubernetes cluster, cloud IAM or SPIFFE. Manual credentials suit teams without one, or anyone who is testing.

For the test machine, that points to Docker Compose with manual credentials. For the cluster, it points to Helm with programmatic access, since a Kubernetes cluster can serve as the OIDC identity provider.